A property-research agent contacts dozens of unfamiliar websites in each run, and it also holds one paid key for a valuation service. Its developer wants certainty that the key never travels to any of those other sites.

Claude Managed Agents handles this with the `networking` field of a vault's `environment_variable` credential, a stored secret that the sandbox sees only as a placeholder. The field decides which outbound hosts the real secret can be substituted for:

```json
"networking": {
  "type": "limited",
  "allowed_hosts": ["api.valuation.example.com"]
}
```

This `limited` form is strongly recommended, since it prevents the key from ever being sent to unauthorized hosts. The alternative, `{"type": "unrestricted"}`, exists for cases where the domains can't be enumerated in advance. The valuation host is known here, so the developer lists it. The environment must be able to reach that host too.